Oren maintains a headless server where Claude Code runs only from scripts. His team's own repository has allow rules and subagent hooks that get skipped there, and since `claude -p` never shows the trust dialog, he has nothing to click.

Claude Code lets you trust an exact folder by hand. In `~/.claude.json`, set `projects["<path>"].hasTrustDialogAccepted` to `true`. For `<path>`, use the repository root, or the folder itself when it's outside a repository. With a repository at `/srv/billing`, the entry looks like this:

```json
{
  "projects": {
    "/srv/billing": {
      "hasTrustDialogAccepted": true
    }
  }
}
```

Oren adds this to the existing file. A trusted folder's files can run commands on the machine, so for a repository he didn't write, he would first read each `.claude/` folder and `.mcp.json` file in it, including those in subdirectories.